The code compiles, but the final step that joins everything into an executable fails. Lucía, who builds internal tools for a language school, has a Zoom Meeting SDK project whose linker settings are still empty.

The Zoom plugin, a partner-built Claude plugin in Anthropic's knowledge-work-plugins repository, covers two linker fields in its Meeting SDK Windows reference. Linker → General → Additional Library Directories lists the folders:

```
$(SolutionDir)SDK\$(PlatformTarget)\lib
C:\vcpkg\packages\jsoncpp_$(PlatformTarget)-windows\lib
C:\vcpkg\packages\curl_$(PlatformTarget)-windows\lib
```

Linker → Input → Additional Dependencies lists the libraries:

```
sdk.lib
ws2_32.lib
%(AdditionalDependencies)
```

The first folder is the Zoom SDK's own `lib` directory. The other two hold jsoncpp and curl as installed by vcpkg, the C++ package manager, at `C:\vcpkg`. Lucía fills in both fields, naming `sdk.lib` and `ws2_32.lib` explicitly and ending with `%(AdditionalDependencies)` as the template does.